A 404 response to a membership lookup in the Claude API can mean that the service account has been archived, while a 400 can mean that the workspace has been archived. Neither case yields a membership record. These two status codes describe how the Get Service Account Workspace Member endpoint, at `GET /v1/organizations/workspaces/{workspace_id}/service_accounts/{service_account_id}`, responds to archived service accounts and archived workspaces.